**Sessions as stateful resources**

A session in Claude Managed Agents (beta) is a stateful resource: its transcript persists until you delete it. The data-handling status of Managed Agents applies to three Claude API endpoints:

- `/v1/agents`
- `/v1/sessions`
- `/v1/environments`

Under that status they are not eligible for HIPAA. They are also not eligible for zero data retention (ZDR), except for self-hosted Managed Agents under Legacy ZDR.